Quarter-end at a fund's back office leaves Dmitri, the operations manager, with four piles: valuation packages from fund managers, accounts that do not match, closing entries, and investor statements waiting to go out.

Claude for Financial Services, in the GitHub repository anthropics/financial-services, groups four agents under fund admin and finance ops. The Valuation Reviewer ingests GP (general partner) packages, runs the valuation template and stages LP (limited partner) reporting. The GL Reconciler, named for the general ledger, finds breaks, traces their root cause and routes them for sign-off. The Month-End Closer handles accruals, roll-forwards and variance commentary. The Statement Auditor audits LP statements before distribution.

Dmitri can assign one agent to each pile, in that order. The README says the agents do not post to a ledger and that every output is staged for human sign-off.